**What an engagement column counts**

An engagement column counts how often the mechanism under test fired during an eval round: memory writes by the agent, calls to the tool, or artifacts produced. `/claude-api hillclimb` tracks this leading indicator apart from the score of the Claude-powered app, so that "did it engage" and "did it help" get separate answers. When the score moves and the engagement rate doesn't, the probable cause is noise or a harness artifact (an effect of the eval machinery). Working out which one comes before any further change.